A Smart Report can still show in the organization's report list after its document was permanently deleted. One way this happens is that the report gets unarchived at the same moment, and the entry may then remain until a subsequent delete goes through. The Compliance API signals this on the `claude_insights_report_deleted` activity by setting `purge_confirmed` to false, while true means the list removal happened too. The boolean is optional and absent from events that predate it.